Mid-conversation system messages are entries with `role: "system"` that appear inside the `messages` array after a dialogue has begun. The Claude Messages API allows them only on models that support the feature, and it asks for no beta header. This Python list shows the shape, and it still opens with a `user` message as the API requires.

```python
messages = [
    {"role": "user", "content": "Help me outline an essay."},
    {"role": "assistant", "content": "Sure. What is the topic?"},
    {"role": "user", "content": "The history of tea."},
    {"role": "system", "content": "Keep replies short from now on."},
]
```